A developer configuring a Claude deployment in a Microsoft Foundry resource may look for a US Data Zone choice and not find it. The hosting option explains this. With Hosted on Anthropic selected, Global Standard is the only deployment type on offer. Selecting Hosted on Azure, where inference runs on Azure infrastructure, makes both of Claude's deployment types available, and the one added by that choice is US Data Zone Standard.